# How to Build the Agent Portal for Zoom Cobrowse

The partner-built Zoom plugin in Anthropic's `anthropics/knowledge-work-plugins` repository includes a customer support co-browsing guide. Co-browsing lets a support agent view a customer's browser in real time through the Zoom Cobrowse SDK. These steps cover the agent's side.

**Step 1: Verify the agent.** The guide recommends checking credentials before any token is generated. Its example `validateAgent(agentId)` finds the agent in the app's database and throws "Agent not authorized for cobrowse" when the record is missing or lacks the `cobrowseEnabled` flag.

**Step 2: Add the frame.** The agent dashboard holds an iframe whose `allow` attribute lists autoplay, camera, microphone, display capture and geolocation.

```html
<iframe 
  id="cobrowse-frame"
  width="1024" 
  height="768"
  allow="autoplay *; camera *; microphone *; display-capture *; geolocation *;"
></iframe>
```

**Step 3: Request a token.** The portal sends a POST to the app's own `/cobrowse-token` endpoint. A `role` of 2 identifies an agent, while 1 identifies a customer. The body also carries a `userId`, the agent's `userName` and the `caseId`.

**Step 4: Load Zoom's desk template.** The returned token goes into the `access_token` query parameter of the iframe's address.

```javascript
async function loadCobrowseSession(caseId) {
  const response = await fetch("/cobrowse-token", {
    method: "POST",
    headers: { "Content-Type": "application/json" },
    body: JSON.stringify({
      role: 2,
      userId: "agent_" + Date.now(),
      userName: getAgentName(),
      caseId: caseId
    })
  });
  
  const { token } = await response.json();
  
  const iframe = document.getElementById("cobrowse-frame");
  iframe.src = `https://us01-zcb.zoom.us/sdkapi/zcb/frame-templates/desk?access_token=${token}`;
}
```

The example page obtains the case with `getCurrentCaseId()` and passes it to `loadCobrowseSession(caseId)`.